**Q: No "Share" option on my Claude skill. Why?**

Check your organization's settings first. Sharing a skill you created is a Team and Enterprise plan feature, and the "Share" button appears only after an owner goes to Organization settings > Plugins & skills, clicks the "Policy" tab, and enables at least one of the sharing toggles.

Your role can also be the cause. If your organization uses custom roles, the role assigned to you must have the "Share skills with groups" capability enabled as well. When the option to share is missing, ask your organization owner to check these settings.